**Q: Building a model dropdown for an internal tool on Claude Managed Agents. What are all the version 5.x options?**

Claude Managed Agents (beta, header `managed-agents-2026-04-01`) supports thirteen version 5.x models in five families:

| Family | Model IDs |
| --- | --- |
| Fable | `claude-fable-5-2`, `claude-fable-5-1`, `claude-fable-5` |
| Mythos | `claude-mythos-5-2`, `claude-mythos-5-1`, `claude-mythos-5` |
| Opus | `claude-opus-5-6`, `claude-opus-5-5`, `claude-opus-5` |
| Sonnet | `claude-sonnet-5-6`, `claude-sonnet-5-5`, `claude-sonnet-5` |
| Haiku | `claude-haiku-5-5` |

The version numbers differ by family: Fable and Mythos use 5, 5-1 and 5-2, Opus and Sonnet use 5, 5-5 and 5-6, and Haiku has a single entry. The selected model goes into the agent, the reusable definition that sessions reference by ID.